During her shift, Yuki followed a runbook step that turned out to be wrong, and four colleagues separately asked her for access to one dashboard. Neither was an incident, yet her replacement should know. The Notes for next oncall section of the `oncall-handoff` report template, in Anthropic's claude-tag-oncall plugin, holds such things. Notes there are dated, concrete and short. The template lists planned maintenance, a flaky dependency to distrust, a customer mid-migration, and a runbook step that turned out wrong, which must come with the correction. Requests that the outgoing oncall fielded get one line, and only if there were enough to form a pattern. The template's example fits Yuki's week: "access requests ×4, all for the same dashboard `<link>`".